The finance sample tasks on Anthropic's Claude product overview page, shown on "Opus High," center on Microsoft Excel. In one, Claude extracts guidance and KPIs from an earnings transcript and a 10-Q filing, builds a comps table (a comparison against peer companies) in Excel, and puts a PowerPoint slide in front of it. In another, it reconciles regional actuals exports with different formats into one summary and flags variances. A third has Claude re-phase the H2 budget while flagging every cell it touched.